Streaming is switched on, yet the product carousel in Hana's grocery app still appears in jumps instead of flowing in smoothly. She built the carousel as a presentation tool, meaning a UI component that the model invokes as a tool call. Anthropic's "A guide to the anatomy of effective commerce agents," dated September 2, 2026, names streaming granularity as the tradeoff of this design. Each top-level argument of a tool call buffers on the server for validation, so sub-components arrive in steps, and that affects perceived latency, the time a user feels until the screen does something.

For a token-level stream, Hana sets this on the tool definition:

```
eager_input_streaming: true
```

The setting skips the buffering, and the server-side schema guarantee goes with it. The guide advises wrapping the call in a retry.